A number theorist has spent a week getting the quantifiers of a conjecture right and worries that an automated run will paraphrase the statement and attack something slightly different.

The `/math-proof:siege` skill, in the math-proof plugin for Claude Code, fixes the wording during setup. A new run creates its run directory DIR (by default `./math-proof-run`) and `DIR/judge/` with `mkdir -p`, then puts the problem at `DIR/problem.md`. A problem given as a file is copied there byte for byte with `cp`:

```
/math-proof:siege conjecture.tex
```

A problem typed as text after the command is written exactly as given, with nothing added, removed or reworded. As the very next action, the skill has Claude read `DIR/problem.md` in full, because that text is pasted into every brief for the judge sub-agent and every prompt for the worker sub-agents.